# Slash Commands in Claude Code: The Basics According to plugin-dev

The plugin-dev toolkit, kept in the anthropics/claude-plugins-official repository on GitHub, has seven skills for building Claude Code plugins. One of them, command-development, deals with creating slash commands. Its subjects are the file format, YAML frontmatter fields, dynamic arguments, file references, bash execution, and command organization and namespacing. It also treats plugin-specific features such as the `${CLAUDE_PLUGIN_ROOT}` environment variable, integration with agents, skills and hooks, and patterns for validation and error handling.

## What a command is

The skill describes a slash command as a Markdown file. The file may open with frontmatter, a block of YAML fields such as `description`, `argument-hint` and `allowed-tools` set between two `---` lines. Frontmatter is optional. Below it comes the command's prompt content, which can hold arguments, file references and bash execution.

## Where a command lives

Three locations are listed, each with its own audience. Project commands go in `.claude/commands/` and are shared with the team. Personal commands go in `~/.claude/commands/` and are the user's own. Plugin commands go in `plugin-name/commands/` and are specific to that plugin.

## How a command receives input

Dynamic arguments come in two forms. `$ARGUMENTS` stands for all of the arguments as a single string. `$1`, `$2` and `$3` are positional, each standing for the argument in that place. The skill's deployment pattern uses two positional arguments:

```markdown
---
description: Deploy to environment
argument-hint: [environment] [version]
---

Deploy to $1 environment using version $2
```

Here `$1` takes the environment and `$2` takes the version.